# Worked example: dating the pieces of a Go admin tool

A developer plans an internal tool on the Anthropic Go SDK with three screens: organization spending, rate limits and user profiles. She wants to know which release first offered everything the tool reads.

**Spending screen.** Version 1.77.0 (2026-09-30) made the Organization API endpoints generally available. It also brought a group of features to the Admin API: Claude Enterprise analytics, per-user usage and cost reports, spend limits, role-based access control (RBAC) groups and roles, and Plugins and Plugin Marketplaces. Removing a plugin's org-wide installation setting became possible in that release too. Her screen needs to list spend limits, and the list endpoint came separately in 1.78.0, published the same day.

**Rate limit screen.** For labels she reads `group`, which has a `display_name` and was added to rate limits in 1.74.0 (2026-09-18). She avoids `group_type`, deprecated in that release. For workspace rate limits she plans on `include_inherited` and `source`, both added in 1.76.0 (2026-09-28).

**Profile screen.** An old prototype read `relationship` from beta user profiles, but 1.69.0 (2026-09-01) removed it in favor of `access_type` and added `external_user_onboarded_at`. She also wants `external_user_details`, which came in 1.72.0 (2026-09-10) together with the `user-profiles-2026-09-04` beta value. The `workspace_id` parameter on the user profiles methods followed in 1.73.0 (2026-09-15).

**Result.** The profile screen needed 1.73.0, the rate limit screen 1.76.0 and the spending screen 1.78.0. The latest of the three decides, so 1.78.0 was the earliest release covering the whole tool.